**`session_thread_id` on tool use events (Managed Agents, beta)**

`session_thread_id`, when set on an `agent.custom_tool_use` or `agent.mcp_tool_use` event in Claude Managed Agents, means the event was cross-posted from a subagent's thread to the primary thread's stream. It is empty on the thread's own events. The field is informational only, and clients do not send it back. The server routes a `user.custom_tool_result` by its `custom_tool_use_id` and a `user.tool_confirmation` by its `tool_use_id`.